Credential access, lateral movement and persistence techniques that an earlier tool had missed entirely were covered once a global financial services customer had over a hundred environment-specific detections in place. It reached that number within the first week after initial integration. The result is reported in Anthropic's case study on Artemis, whose Claude-powered security platform the customer had adopted.